A developer at a manufacturing firm pages through Claude records to fill a reporting database. During busy hours some requests are throttled, and his error handler tries to move on to "the next page" so that the loop keeps going. He worries about gaps in the report.

The Claude Compliance API has a simple rule for this: do not advance the pagination cursor on a 429. A cursor is the marker of position that a client carries from one page to the next. The failed request returned no data, so the cursor from the last successful page is still correct.

His handler should keep that cursor, wait the seconds given in the `retry-after` header, and resend the request with the cursor unchanged. If the header is absent, it backs off exponentially from 1 second, doubling up to 60 seconds. The stored cursor changes only after a page succeeds.